Why might three tools, each given the number 10, report different member counts for the same Anthropic organization? The Claude Admin API clients treat the value differently. A Python loop continues past ten because its iterator fetches more pages, so `limit=10` only sizes each page. A curl request stops after one page, since each request returns exactly that and the caller must paginate by cursor. The `ant` CLI stops at ten on purpose, because `--limit` is a cap for its member, invite, workspace, workspace-member and API-key lists under `ant beta:organization`.